**Does Claude Tag know what we agreed on in a meeting?**

*We settled our branch naming rules out loud at standup, and two of us refined them over DMs. I figured Claude would have picked that up, but it ignored them.*

It had no way to see them. Claude Tag, the way you bring Claude into work from Slack, can draw on whatever your team has written down: decisions, conventions, postmortems and the like all serve as context. Two kinds of knowledge stay invisible to it, namely things that were only spoken and things that live in DMs. Your naming rules fall into both groups. Write them up somewhere the team can read them, and they become material Claude can use.